# Closing Versus Risk-Accepting a Gap in the Regulatory-Legal Plugin

The gap-surfacer skill in the regulatory-legal plugin, part of Anthropic's claude-for-legal repository, keeps a tracker of compliance gaps between regulations and company policies. Two of its modes take a gap off the open list, and they record different things.

Mode 3 closes a gap:

```
/regulatory-legal:gaps --close GAP-001
Resolution: "Policy updated v2.3, approved [date]"
```

Mode 4 risk-accepts a gap:

```
/regulatory-legal:gaps --accept GAP-002
Rationale: "Requirement applies only to [condition we don't meet]. Revisit if [trigger]."
Accepted by: [name with authority]
```

| | Mode 3 | Mode 4 |
|---|---|---|
| Flag | `--close` | `--accept` |
| Input from the user | Resolution note | Rationale, plus the name of someone with authority |
| New status | closed | risk-accepted |
| Effect on the record | Resolution and close date are recorded | Entry stays in the tracker, is not deleted, and leaves the open-gaps report |

Closing records that the gap has been resolved. The skill warns that this step, like certifying compliance, carries legal consequences: a certification later shown to be wrong can be used against the company, and premature closure leaves exposure unaddressed.

Risk acceptance records a decision not to fix the gap. The skill regards "we're not going to fix this" as a valid decision, and adds that it should be documented. The template rationale does two jobs. It explains why the requirement does not apply, by naming a condition that the company does not meet, and it sets a trigger for looking at the gap again.